**Will one Agent Skill behave the same on claude.ai, the Claude API and Claude Code?**

*I wrote a Skill (a `SKILL.md` file plus some scripts) and want to reuse it everywhere. Can I assume one environment?*

No. The runtime an Agent Skill gets depends on the product surface running it, and the differences concern network access and packages. On claude.ai, a Skill may have full, partial or no network access, depending on user or admin settings. On the Claude API, there is no network and no package installation during execution. In Claude Code, the Skill has full network access, and packages should be installed locally, not globally. Decide which surfaces you are targeting before writing the scripts, and plan them around those limits.